**My understanding is that GDPR follows the people whose data is processed, not where the company sits. Does the compliance-check skill in Anthropic's legal plugin describe it that way?**

Yes. The `compliance-check` skill in the Legal Productivity Plugin, part of Anthropic's anthropics/knowledge-work-plugins repository, describes the scope of the GDPR (General Data Protection Regulation) this way: it "applies to processing of personal data of individuals in the EU/EEA, regardless of where the processing organization is located." On that description, an organization based outside the EU/EEA is still covered when it processes personal data of individuals there. The skill notes that it does not provide legal advice and that current requirements should be verified with authoritative sources.